Wen contributes to an open-source static site generator and wants the commands Claude Code runs in its sandbox to read the repository but little else in her home folder, where the checkout lives. She would rather not hard-code her own path, because other contributors share the settings file.

Two keys together do this in the project settings, `.claude/settings.json`. `denyRead` limits reads in the home directory, and `allowRead` re-opens the project:

```json
{
  "sandbox": {
    "filesystem": {
      "denyRead": ["~/"],
      "allowRead": ["."]
    }
  }
}
```

The file that holds the rule matters. In project settings, Claude Code resolves `.` to the project root, which is what Wen wants. In user settings (`~/.claude/settings.json`), the same `.` resolves to `~/.claude`, so pasting the snippet there would re-open that folder and not her repository.